**Exercise set: predict the Compliance API response**

*Setting.* A Claude Console organization is linked to a Claude Enterprise parent organization and has accepted the Enterprise Frontier Safeguards terms. The parent's Compliance API is off. Predict each outcome before reading the answer.

**1. A Console Admin API key restricted to the organization calls `GET /v1/compliance/activities`.**
It works. The Activity Feed, including Access Transparency events, is one of four features available here to a credential restricted to the organization. The others are the Transparency log (under `/v1/compliance/transparency_log/`), Safety Cases and Safety Notices (under `/v1/compliance/review/cases` and `/v1/compliance/review/notices`), and flagged messages (`GET /v1/compliance/review/items/{item_id}`, read with an access token instead of a key).

**2. The same key requests the organization's groups.**
The response is a 403, since a Console Admin API key cannot carry the scopes that endpoint needs.

**3. A key that does hold the right scopes requests projects.**
This time the status is 400, "Compliance API not enabled". Users, roles, chats and files behave the same way: 403 points to the key type, and 400 points to the parent's setting.

**4. The feed is searched for yesterday's member sign-ins.**
None are recorded. Sign-ins, like group changes, are the parent organization's activities and are not captured while its Compliance API is off.

**5. A 403 body reads as follows. What does the key hold?**

```json
{
  "error": {
    "type": "permission_error",
    "message": "Missing required scopes. Got: ['read:compliance_activities'] Needed one of: ['read:compliance_user_data', 'read:org_audit']"
  }
}
```

Only `read:compliance_activities`, the list after `Got:`. The list after `Needed one of:` shows what the endpoint accepts. A delete endpoint would have written `Needed: [...]` there.